The creator of a chess-training web app has an agent session ready, with the repository cloned and GitHub tools connected, and is now hunting for a special "commit" or "push" API call to trigger the work.

Claude Managed Agents takes the request as ordinary language instead. The developer sends the session a `user.message` event, a message from the user whose text describes the job. In Python:

```python
client.beta.sessions.events.send(
    session.id,
    events=[
        {
            "type": "user.message",
            "content": [
                {
                    "type": "text",
                    "text": "Fix the type error in src/utils.ts, commit it to a new branch, and push it.",
                },
            ],
        },
    ],
)
```

One sentence covers the fix, the branch and the push. With the GitHub MCP server declared on the agent, the agent can create the branch, commit and push. GitHub access is in beta under the header `managed-agents-2026-04-01`.